A site supervisor has watched a demo of a chat assistant that looked fine in a conference room. Her technicians wear gloves all day, though, and some of the plant's machines are older than the people who run them. She doubts that the demo says much about her floor.

Anthropic's customer story on IFS Nexus Black, maker of the Claude-based assistant Resolve, names the same concern: industrial companies need AI that works in their actual operating environments. It gives three examples. Engineers can't type into a chatbot when they're wearing gloves. Offshore wind farms need systems that work without signal. Manufacturing plants require solutions that speak the language of their 40-year-old machinery. The story ties these demands to the cost of error, since in these environments one mistake prolongs a power outage, shuts down a production line or costs millions in wasted inventory.